Specificity is one of the prompt changes to make when an application moves from an earlier generation of Claude to a current Claude model, such as Claude 4.6 and later models or Claude Haiku 4.5. In practice it means stating the behavior you want and describing exactly what should appear in the output. During the migration, review each existing prompt with that test in mind: if a quality or element matters in the result, the prompt should say so in plain words.